Prosper Global's CARM (Community Accountability Reporting Mechanism) was handled by hand before the organization brought in Claude. For each community report, someone had to transcribe it, translate it, read it, assign a theme, grade its severity against the organization's guidance, and route it for action. Strain appeared in three places. Volume exceeded what teams could process quickly, local dialects were difficult to translate and answer, and two graders could give the same case different grades.